**Studying tokenizers for a course. What does a model such as Claude gain from long tokens, and what from short ones?**

Each size solves a different problem. A token is the smallest individual unit of a language model, and it can be anything from a whole word down to a subword, a character, or a Unicode byte. Larger tokens improve data efficiency during both inference and pretraining (the initial training on a large unlabeled text corpus), which is why they are used when possible. Smaller tokens are what allow a model to handle uncommon words or words it has never seen before. An unusual chemical name or a freshly coined term is the sort of input where the smaller units matter.